Risk and compliance is among the eight dimensions that the readiness matrix in Anthropic's Enterprise AI Transformation Guide scores from 1 to 6. The lowest level, "Building foundation" (1-2), describes a reactive approach with manual controls. The middle level, "Growing capability" (3-4), describes an established program with regular audits. The top level, "Transformation ready" (5-6), describes a proactive approach with automated controls.